**Q: I'm new to this. I paste about 20 pages of sales records right under my instructions and ask Claude to analyze them. Is it fine to leave it all as one block of text?**

It is better to mark where the data starts and stops. With no clear boundary, Claude might have trouble telling your instructions apart from the records you want analyzed. Put an opening XML tag before the data and a matching closing tag after it, and keep your instructions outside the tags:

```
Analyze the sales records below.

<sales_records>
{sales_records}
</sales_records>
```

Here `{sales_records}` stands for the 20 pages you insert. The tags create a clear separation between the parts of the prompt, so Claude can see which text is the request and which text is the material.